# Decision guide: restoring prompts for read-only MCP tools in Claude Desktop on 3P

From version 20.3155.0, Claude runs some read-only tools of recognized vendor servers without a prompt in the Claude tab when they have no policy entry. This matters when the `headers` of a `managedMcpServers` entry hold a key that your users share: Claude can read whatever that key lets these tools read, and nobody is asked. Two settings bring the prompt back, and either should be in place before devices update.

| | `"ask"` in the entry's `toolPolicy` | `mcpPersistentAlwaysAllowEnabled` set to `false` |
|---|---|---|
| Scope | One tool, or `"*"` for every tool of one server | Every server |
| Auto mode (a safety classifier reviews calls) | Claude asks | Claude doesn't ask |
| Scheduled tasks | Users can't approve the tool for later runs, so each run that calls it waits | Runs stop using standing approvals unless `mcpScheduledTaskApprovalLifetimeDays` is `1` or more |

**Choose `"ask"`** when the concern is a particular server or when the prompt must appear in Auto mode.

**Choose `mcpPersistentAlwaysAllowEnabled: false`** for a change across all servers, and expect its wider effects. Claude starts asking before built-in web searches and stops using the standing approvals that users gave for other tools in the Claude tab. It adds no prompt for these read-only tools in Auto mode or bypass permissions mode (**Skip all approvals**).

**Don't choose `mcpWriteToolsAlwaysAllowEnabled` for this problem.** Set to `false` (19.9903.0 or later), it ends standing approvals in the Claude tab only for tools that their server doesn't mark as read-only, and users can still approve those for the rest of a task. It leaves out scheduled runs, tools set to `"allow"`, and local Code sessions, apart from the built-in Microsoft 365 connector's write tools from 20.12914.0. In Auto mode the classifier still decides, with no added prompt.